Which model answers, how many tokens it may produce and what the user asks are all stated per request in a Claude API Message Batch. In Ruby, these settings are nested in a hash under the request's `params` key. The example below asks `claude-opus-5-6`, given as a Symbol, for a summary with `max_tokens` set to 16000.

```ruby
settings = {
  model: :"claude-opus-5-6",
  max_tokens: 16000,
  messages: [{ role: "user", content: "Summarize climate change impacts" }]
}

batch = client.messages.batches.create(
  requests: [{ custom_id: "request-1", params: settings }]
)
```